The "relaxed" type of enum parameters in the Anthropic Ruby SDK means that a parameter accepts either an enum constant or its literal value. Constants preserve the tagged type information, which ties the symbol to its enum for the Sorbet type checker. The literals `model: :"claude-opus-5-6"` and `service_tier: :auto` are also permissible. This call uses constants:

```ruby
anthropic = Anthropic::Client.new
anthropic.messages.create(
  max_tokens: 1024,
  messages: [{role: "user", content: "Hello, Claude"}],
  model: Anthropic::Model::CLAUDE_OPUS_5_6,
  service_tier: Anthropic::MessageCreateParams::ServiceTier::AUTO
)
```